**Handing a complex task from a slash command to an agent**

When a task is complex, such as a deep code review, a slash command in a Claude Code plugin can pass it to one of the plugin's agents. The author writes the agent's name into the prompt, as in "Initiate comprehensive review of @$1 using the code-reviewer agent", where `@$1` references the file given as the first argument. Claude then uses the Task tool to start the agent, on the condition that the agent exists in `plugin/agents/`. The plugin-dev plugin's command-development skill calls this pattern agent integration.